**Auditing the auto mode classifier in Claude Code**

To see what the auto mode classifier concluded about a tool call, inspect the `claude_code.tool_decision` telemetry event on Claude Code v2.1.301 or later. An approval is recorded as `"allow"` and a block as `"block"`, while `"no_verdict"` and `"unavailable"` explain denials made without a usable verdict. The same record is kept in plan mode when the classifier reviews commands there. Some events omit it, such as calls approved in auto mode without asking the classifier. The attribute to query is `classifier_verdict`.